**Q: I've always believed an agent needs a huge detailed prompt or a RAG pipeline to know about my project. Is that how Claude Code gets its context?**

No. Claude Code gathers context directly through tool interactions with the environment, rather than relying on detailed prompts or RAG (retrieval-augmented generation) processes. When asked to add a test, for example, it can call a tool to read the existing files and another to run the tests, and those results tell it about the codebase.

Computer Use works the same way. When it tests a web application, its context comes from the screenshot returned by each tool call, which shows the current state of the interface. In both agents, the tools are what connect Claude to the environment.